Which batches exist, and which of them have ended? A Python script for the Claude Message Batches API can answer in one loop, because each listed batch object carries an `id` and a `processing_status`. The output covers all batches rather than the first page alone, as the Anthropic Python SDK fetches later pages during iteration. The method to loop over is `client.messages.batches.list(limit=20)`.

```python
client = anthropic.Anthropic()

for batch in client.messages.batches.list(limit=20):
    if batch.processing_status == "ended":
        print(batch.id)
```